Employees at a bicycle manufacturer keep asking the help desk whether their request for a new Claude connector was approved. A developer wants a small bot that looks up the organization's connectors and the requests for them, using a credential the team already has: a Compliance Access Key.

That became possible on December 9, 2026. A Compliance Access Key with the `read:compliance_org_data` scope became able to read an organization's connectors and connector requests through the Connectors API, which is part of the Admin API. The Connectors API was in beta for Claude Enterprise organizations.

The bot can report decisions too. The Compliance API Activity Feed records the approvals, denials, and blocks that Enterprise Admin API keys make. If the manufacturer's admins handle requests with such a key, the feed is where the bot finds those actions.